Three questions about Claude Code's `/code-review` command lead to the same tool. One is how well the review performs on your own repository's past bugs, including where it falls short. Another comes up after a bug slips past review: why it was missed, and which `REVIEW.md` rule would close that gap. The third arises while editing the root `REVIEW.md`, when you want proof that the edit is an improvement ahead of merging. Each of these is a case for `/eval-builder`, which Claude Code offers in public beta.